**Claude's summary said our meeting notes set a March deadline, but the notes I pasted say May. Does that count as a hallucination, or is the term only for invented facts about the world?**

It counts. A hallucination is generated text that is factually incorrect or inconsistent with the context the model received. Your case is the second kind: the summary contradicts the notes in the prompt. A false statement about the outside world would be the first kind. Even the most advanced language models, Claude among them, sometimes produce such text, and it can undermine the reliability of an AI-driven solution built on top. Techniques such as allowing uncertainty, grounding in direct quotes and verifying with citations make these errors much less frequent, though they do not remove them entirely.